Right after Yuki's code shortens an old tool result in her coding agent's history, the Claude API rejects the next request. The agent uses thinking, and the only change was that one shortened result.

A preserved thinking check can cause this. On Claude models that run this check, collapsing an earlier tool result client-side counts as an edit to history. The edit invalidates every thinking block after it, so the next request can be rejected.

Yuki has two fixes on those models. She can trim on the server through `context_management.edits` on `client.beta.messages.create` in the Python SDK, using context editing (`clear_tool_uses_20250919`, beta `context-management-2025-06-27`) to remove older tool results, or compaction (`compact_20260112`, adding beta `compact-2026-01-12`) to summarize older turns. Alternatively, she can keep her client-side pruning and drop the affected thinking blocks, those that follow the edited result, whenever she prunes.